**Upstreams of the Claude apps gateway**

The Claude apps gateway forwards Claude Code inference requests to a model provider, which it calls an upstream. Six are supported: Amazon Bedrock, Claude Platform on AWS, Claude Models on Google Cloud (Anthropic managed), Google Cloud's Agent Platform, Microsoft Foundry, and the Anthropic API. Forwarding includes per-upstream model translation and failover. Three kinds of upstream carry a gateway version requirement that should be checked before adding them: Amazon Bedrock Mantle, Claude Platform on AWS, and Claude Models on Google Cloud (Anthropic managed).